A community choir's sheet music library, written in C#, stores an identifier such as `file_011CNha8iCJcU1wXNR6q4V8w` for a file held by the Claude API. The director wants a button that retrieves that file, and the developer's first attempt, passing the identifier around as a bare string, has gone nowhere.

With the Anthropic C# SDK, the identifier travels inside a parameters object. The class is `FileDownloadParams`, and it needs the directive `using Anthropic.Models.Files;` at the top of the source file. Its `FileID` property, spelled with a capital `ID`, says which file to fetch. The object is then passed to `client.Files.Download`.

```csharp
using Anthropic;
using Anthropic.Models.Files;

AnthropicClient client = new();

FileDownloadParams parameters = new() { FileID = "file_011CNha8iCJcU1wXNR6q4V8w" };

using var response = await client.Files.Download(parameters);
```

The awaited result is an `HttpResponse`, the type that the SDK returns for binary content such as non-JSON data.